**Rejecting a malformed tool name in a hook script**

A tool name made of anything other than letters, digits and underscores fails the regex `^[a-zA-Z0-9_]+$`, and a Claude Code command hook can refuse it. After `set -euo pipefail`, the script captures stdin with `input=$(cat)` and pulls the name out with `jq -r '.tool_name'`. A mismatch triggers these lines, where exit code 2 signals a blocking error:

```bash
echo '{"decision": "deny", "reason": "Invalid tool name"}' >&2
exit 2
```

This is the Input Validation example from the hook-development skill in Anthropic's plugin-dev toolkit, whose advice is to always validate inputs in command hooks.